A gateway administrator at a consulting firm wants every Claude Code request to begin with a house style reminder, so she inserts her own entry at the front of the system prompt before forwarding to `api.anthropic.com`.

That placement has a side effect. Claude Code's first system block is an attribution block with the client name, version and a conversation-derived fingerprint, and `api.anthropic.com` strips it when it arrives unchanged in first position. Once a gateway adds or moves another system block ahead of it, the model sees the attribution block, and the block becomes part of the prompt cache key.

Her gateway should forward the `system` array exactly as received, with the attribution block still first. If she truly must reshape system content, the client-side setting `CLAUDE_CODE_ATTRIBUTION_HEADER=0` makes the Claude Code CLI omit the block.